Amara leads an engineering team that uses Claude Code daily. Her developers keep leaving the conversation to check builds, she is nervous about production config, and she wants a record of what installed customizations do.

Anthropic's October 1, 2026 announcement of mods, small TypeScript functions that change how Claude Code works, gave an example for each concern. For CI/CD status, a mod can show the pipeline's state in a pane beside the conversation and update it as builds pass or fail. For production safeguards, a mod can require confirmation before any command touches production config. For audit logging, a mod that loads first can record every call that every other mod makes.

These are examples of controls that teams can build for themselves with mods. The audit example is conditional on load order, so Amara's logging mod has to load first.